Finding vulnerabilities in source code, testing live endpoints with a penetration test, and applying auto-generated fixes can all be done from Claude Code by writing prompts such as "Scan this directory for security vulnerabilities". The Claude marketplace plugin that supplies these three abilities is called AWS Agents for DevSecOps.